An assistant principal reviewing a tiered math lesson notices a line at the bottom of the teacher plan and asks what it says about where the content came from.

That line comes from Anthropic's `k12-lesson-differentiation` skill. The skill normally draws prerequisite standards and misconceptions from the Learning Commons Knowledge Graph (KG), a connector that gives Claude access to academic standards across all 50 states. When the Knowledge Graph is not connected for a math lesson, the skill tells Claude to proceed from best knowledge and add this footer to the teacher plan:

"Generated without the Learning Commons KG. Prerequisite grounding and misconceptions reflect general best practice."

Seeing the footer tells her that those parts of the plan were not retrieved from the Knowledge Graph.